`add-request-protection` belongs to the Arcjet plugin listed in the Claude marketplace. The skill adds security protection to a server-side route or endpoint, and its description names four protections: rate limiting, bot detection, email validation and abuse prevention. It is deprecated. The plugin's listing says to use the `arcjet` skill instead of `add-request-protection`.